# Code review: a continue request for a message thread

The Python function below builds follow-up requests for a message thread, the beta Claude Messages API feature in which the server briefly keeps a conversation. It was adapted from stateless code.

```python
def build_continue(model, first_response_id, last_reply, user_text):
    headers = {}  # beta header was sent on the create request
    body = {
        "model": model,
        "max_tokens": 1024,
        "system": None,
        "messages": [last_reply, {"role": "user", "content": user_text}],
        "thread": {"type": "continue", "previous_message_id": first_response_id},
    }
    return headers, body
```

**Missing header.** Sending `message-threads-2026-08-12` once at creation isn't enough. Each request in the thread needs it.

**`"system": None`.** This serializes to `null`, which still counts as sending the field and produces a 400. Remove the key. The same rule covers `tools`.

**`last_reply` in `messages`.** The thread already holds Claude's previous response, and a continue request that begins with it returns an error. Keep the reply in the local transcript and send only what is new, which usually begins with a `user` message.

**`first_response_id`.** Threads are append-only and an `id` can be continued one time. Reusing the first `id` works for the second turn only, so pass the most recent one.

The corrected version:

```python
def build_continue(model, latest_response_id, user_text):
    headers = {"anthropic-beta": "message-threads-2026-08-12"}
    body = {
        "model": model,
        "max_tokens": 1024,
        "messages": [{"role": "user", "content": user_text}],
        "thread": {"type": "continue", "previous_message_id": latest_response_id},
    }
    return headers, body
```

**One check for the caller.** Whatever sends this request should use the API key and workspace that created the thread, and on Claude Platform on AWS the same IAM role or user. A different organization, workspace, user or service account gets `thread_not_found`.